**Account level and role level: the two AWS settings behind STS federation to the Claude API**

AWS workloads can reach the Claude API through Workload Identity Federation by calling the STS `GetWebIdentityToken` API for an identity token. That call depends on two separate AWS settings, and both must be in place.

| | Account level | Role level |
|---|---|---|
| Setting | Outbound web identity federation flag | IAM policy allowing `sts:GetWebIdentityToken` |
| Applies to | The whole AWS account | The role that the Lambda function, EC2 instance or ECS task runs as |
| How it is set | **IAM > Account settings** in the AWS console, or boto3 | Attached to the role |

The flag starts out off. While it stays off, `GetWebIdentityToken` fails with `OutboundWebIdentityFederationDisabledException`. In Python, the boto3 IAM client has one call that enables the flag and another that retrieves the account's STS issuer URL:

```bash
python3 -c "import boto3; boto3.client('iam').enable_outbound_web_identity_federation()"
python3 -c "import boto3; print(boto3.client('iam').get_outbound_web_identity_federation_info())"
```

The role-level policy grants one action on `"Resource": "*"`:

```json
{
  "Version": "2012-10-17",
  "Statement": [
    {
      "Effect": "Allow",
      "Action": ["sts:GetWebIdentityToken"],
      "Resource": "*"
    }
  ]
}
```

Three prerequisites stand behind these settings. The workload, whether an EKS pod, ECS task, Lambda function or EC2 instance, needs an attached IAM role. It also needs the `aws` CLI or an AWS SDK available inside it. Whoever does the Anthropic half of the setup needs Claude Console permission to create service accounts, federation issuers and federation rules for the organization.